A museum's education officer ran a public online lecture as a Zoom webinar and now wants to know who attended. A volunteer who writes scripts for the museum has already pulled attendance for ordinary staff meetings and wonders whether the same address applies.

Webinars have their own path. According to the REST API Reports reference in the partner-built Zoom plugin for Claude, found in the GitHub repository anthropics/knowledge-work-plugins, the Zoom Webinar Participants Report is retrieved with:

```bash
GET /report/webinars/{webinarId}/participants
```

The volunteer replaces `{webinarId}` with the identifier of the lecture's webinar. The path has the same shape as the Meeting Participants Report, `GET /report/meetings/{meetingId}/participants`, but it uses `webinars` in place of `meetings` and a webinar ID in place of a meeting ID.